Who takes over when the fixes for a Verification Portal message run out and a cloud account still won't link? The answer is the same for all three clouds that Claude Platform's linked cloud accounts cover, so it doesn't matter whether the trouble is with an Azure subscription, a Google Cloud project, or an AWS account. There are two contacts to choose from: Anthropic support (https://support.claude.com/en/articles/9015913-how-to-get-support) or the organization's Anthropic account team.